Test failures and previous attempts can serve as the material for the next round of work when Claude repeats a task. In a self-referential cycle of this kind, Claude reads what it produced earlier and can refine it, with the improvement proceeding autonomously. This is the claim that the Claude plugin marketplace listing makes for Ralph Loop, the plugin that re-feeds the same prompt while preserving file modifications and git history between iterations.